# Code review: a Python tool loop that filters Claude's thinking blocks

This Python function appends a Claude API response, parsed from JSON into a dict, to the conversation before tool results are returned. Thinking is on, so the response's `content` list can include thinking blocks, which carry Claude's reasoning.

```python
def add_assistant_turn(messages, response):
    kept = []
    for block in response["content"]:
        if block["type"] == "thinking" and block["thinking"] != "":
            kept.append(block)
        elif block["type"] in ("text", "tool_use"):
            kept.append(block)
    messages.append({"role": "assistant", "content": kept})
```

**The type check loses redacted blocks.** If safety redaction applies to part of the reasoning, the API can return a block of type `redacted_thinking`, which has encrypted data and no text. This loop matches only `thinking`, so the redacted block disappears without a warning and the turn breaks. It has to go back just as an ordinary thinking block does.

**The emptiness check discards valid blocks.** An empty `thinking` string is possible under every `display` value, and a signature is all that such a block needs to be valid. An empty block from `display: "omitted"` is a different thing from a redacted block, yet this function throws away both.

**Partial removal is rejected.** When several thinking blocks come in a row, dropping some of them, editing them or changing their order produces a 400 error. A request that returns tool results must also include every thinking block from the turn in progress.

The fix is to stop filtering and pass `content` through untouched as a single assistant message:

```python
def add_assistant_turn(messages, response):
    messages.append({"role": "assistant", "content": response["content"]})
```